Capitec's internet banking was rebuilt by one engineer, working with Claude Code, who had never seen the codebase. He spent his first week questioning whether the mission was possible, then attached the repository to Claude Code and began working through it. Within four months he had chosen a framework, planned how to take the system apart, and decided to retire the old internet banking APIs in favor of the Capitec app's more modern backend. The build reached staff pilot in that time.